A genealogy site runs agents on Google Kubernetes Engine (GKE) that build family-tree charts, and it hopes to keep existing sandboxes when it adds an outbound proxy. They can't be kept.

Once the egress gateway of self-hosted Claude Managed Agents is enabled, sandboxes from before the change can't start their workers. Removing them permanently deletes the `/workspace` files of every session in the environment, even finished ones, so copy the charts you need first. Then run:

```bash
kubectl -n cma scale deployment cma-dispatcher --replicas=0
kubectl -n cma delete sandboxwarmpools --all
kubectl -n cma delete sandboxclaims --all
kubectl -n cma delete sandboxes --all
```

The last command applies only on GKE. Repeat `kubectl -n cma get sandboxes,pods,pvc` until nothing is found. The dispatcher starts again with the later `helm upgrade` that turns on the sandboxes' side. An environment that has run no sessions skips all of this.